**How to list Claude Code and feedback setting changes from the Compliance API**

The Compliance API endpoint `GET /v1/compliance/activities` returns activities in a paginated `data` array. This procedure extracts five on/off settings from those activities, using plain Python on the parsed JSON.

1. Fetch pages until `has_more` is `false`. A page can hold fewer than `limit` activities while more remain.
2. Keep the activities whose `type` is `claude_organization_settings_updated`.
3. Walk each activity's `updates` array and match each entry's `type` against the settings of interest.

For Claude Code, three types apply here. `claude_code_web_enabled` records a change to the organization's Claude Code cloud sessions setting. The other two concern Claude Code Desktop: `claude_code_desktop_bypass_permissions_enabled` covers bypass-permissions mode, and `claude_code_desktop_auto_permissions_enabled` covers auto-permissions mode.

Completion feedback needs two entries, since the feed tracks it per product. The Workbench setting is `workbench_completion_feedback_enabled`, and the Claude.ai setting is `claude_ai_completion_feedback_enabled`.

```python
LABELS = {
    "claude_code_web_enabled": "Claude Code cloud sessions",
    "claude_code_desktop_bypass_permissions_enabled": "Desktop bypass-permissions mode",
    "claude_code_desktop_auto_permissions_enabled": "Desktop auto-permissions mode",
    "workbench_completion_feedback_enabled": "Workbench completion feedback",
    "claude_ai_completion_feedback_enabled": "Claude.ai completion feedback",
}

def report(page):
    for activity in page.get("data", []):
        if activity.get("type") != "claude_organization_settings_updated":
            continue
        for update in activity["updates"]:
            label = LABELS.get(update.get("type"))
            if label:
                print(
                    activity.get("created_at"),
                    label,
                    update.get("previous_value"),
                    "->",
                    update.get("current_value"),
                )
```

All five types report `previous_value` and `current_value` as optional booleans or null. The script therefore reads them with `.get()` and prints `None` for a missing or null value instead of treating it as `False`.